Nadia teaches evening classes and uses Claude only in a browser tab. Her brother's agent tools work in his desktop app, and she asks why they can't simply appear for her.

He runs the Managed Agents MCP server quickstart (TypeScript, anthropics/claude-quickstarts) over stdio, where the client spawns the server as a local process. Browser claude.ai can't spawn one, so stdio works only with Claude Desktop and Claude Code. The HTTP transport reaches claude.ai, but the URL is then public and the bearer token is the gate. He generates it this way:

```bash
echo "MANAGED_AGENTS_MCP_TOKEN=$(openssl rand -hex 32)" >> .env
```

The server compares the token in constant time, never logs it, and answers a wrong one with a bare 401. The quickstart gives two warnings: don't deploy without TLS, and rotate the token like any API key.